Volunteers at a community theater keep renaming their Zoom rehearsal calls, and the stage manager wants a short notice saying what a call used to be called and what it is called now. Her nephew is writing the small integration.

He listens for `meeting.updated`, the Zoom WebSocket event triggered when meeting settings are changed. The partner-built Zoom plugin in Anthropic's knowledge-work-plugins repository gives this sample in its WebSockets event reference:

```json
{
  "event": "meeting.updated",
  "payload": {
    "account_id": "abcD3ojkdbjfg",
    "object": {
      "id": 1234567890,
      "topic": "Updated: Weekly Team Sync"
    },
    "old_object": {
      "topic": "Weekly Team Sync"
    }
  }
}
```

In the sample, `payload.object` holds the meeting `id` and the new `topic`. The previous `topic` sits in `payload.old_object`, a sibling of `object` rather than a field inside it. Reading both gives him the before and after titles for the notice.